A 500-millisecond wait gives the example Zoom Video SDK bot on Linux time to finish leaving a session before its resources are released. The wait happens only when `isInSession()` reports true and `leaveSession(false)` has just been called. Whether or not the bot was still in a session, three actions follow in order:

```cpp
video_sdk_obj->cleanup();
DestroyZoomVideoSDKObj();
delete delegate;
```

This sequence is step 7, Cleanup, of `main.cpp` in the Session Join Pattern example that the partner-built Zoom plugin provides in anthropics/knowledge-work-plugins.